**Q: My Claude computer use agent works on my Linux VM, but on my MacBook every click drifts the same way. Is this a Mac bug?**

It's most likely a scaling gap in your code. Claude reports coordinates in the pixel space of the screenshots you send back. If you apply those numbers unscaled to a display of another size, the clicks are consistently offset in one direction.

Before clicking, multiply each coordinate by the ratio of screen size to screenshot size:

```python
screen_x = x * screen_width / screenshot_width
screen_y = y * screen_height / screenshot_height
```

macOS Retina displays add a wrinkle: they capture at a device pixel ratio of 2, so the image has twice the resolution of the logical screen coordinates. Either shrink the screenshot by 2x before sending it, or halve the returned coordinates.